A curl command that fetches an organization's invites from the Claude API can carry two headers, one for credentials and one for the version:

```bash
curl https://api.anthropic.com/v1/organizations/invites \
    -H 'anthropic-version: 2026-10-21' \
    -H "Authorization: Bearer $ANTHROPIC_API_KEY"
```

The key stored in `$ANTHROPIC_API_KEY` travels as a bearer token under `Authorization`. The value `2026-10-21` belongs to the other header, which List Invites (`GET /v1/organizations/invites`) treats as optional and which is named `anthropic-version`.